A business journalist writing about a takeover bid wants to say how much extra the buyer is offering over the normal share price, and whether that is unusual. The measure is the control premium, which the valuation reference of the initiating-coverage skill, in the equity-research plugin of Anthropic's anthropics/financial-services repository, defines as follows:

```
Control Premium = (Offer Price - Unaffected Price) / Unaffected Price
```

The unaffected price is the target's stock price 1-2 days before the announcement, so she needs the price from that window and not from after the news. She subtracts it from the offer price and divides the difference by the unaffected price. The reference gives a typical range of 20-40%, against which she can compare her result.